A two-person team behind a veterinary clinic scheduling app wants Claude to call appointment tools that run on a private VM. They have no Kubernetes cluster and are drafting a checklist to see whether their setup is enough.

For MCP tunnels on Claude Platform, a research preview on the Claude API that links a workspace to private Model Context Protocol (MCP) servers, five things must be in place before deployment:

1. A deployment target, either a Kubernetes cluster or a VM with Docker and Docker Compose.
2. A tunnel.
3. A way for the tunnel stack (cloudflared and Anthropic's proxy) to authenticate to the Tunnels API.
4. At least one MCP server running in the private network.
5. The required outbound connectivity.

Kubernetes is only one of the two options, so a VM qualifies once Docker and Docker Compose are installed on it.